A `user.message` event inside `initial_events` gives a Claude Managed Agents agent its first task during session creation, so no separate send call is needed. In the Python SDK, the event has a `content` list of blocks and is passed to `client.beta.sessions.create()` together with `agent` and `environment_id`:

```python
session = client.beta.sessions.create(
    agent=AGENT_ID,
    environment_id=ENVIRONMENT_ID,
    initial_events=[
        {"type": "user.message", "content": [{"type": "text", "text": "Write a README for this project."}]},
    ],
)
```